# Timeline: The Fictional Incident INC-2041 in Anthropic's On-Call Kit

INC-2041 never happened. It is a made-up incident thread in Anthropic's GitHub repository `anthropics/oncall-kit`, stored at `test-fixtures/corpus/threads/INC-2041.md` in a directory of fictional test-fixture threads. Its heading states this outright: `INC-2041 — 2026-07-03 (FICTIONAL — test fixture)`. The file imitates the conversation in a team's incident channel, and it follows one problem from the first alert to the all-clear.

1. **Alert.** At 02:52 on 2026-07-03, `alerts-bot` posts that `deploy-error-rate` is firing and points readers to `#ci-alerts`.
2. **Acknowledgement.** Priya Shah, the only person who posts in the thread, replies "on it."
3. **First hypothesis.** She suspects a flaky canary and then rejects the idea: "no, canary genuinely passed; diffing the release."
4. **Investigation.** Her notes list three checks: the error rate by release tag, a diff of the release against the previous one, and the canary results in the pipeline.
5. **Root cause.** She writes, "error spike post-release; canary missed it (too small sample)."
6. **Fix.** The remedy is recorded in two words, "rolled back."
7. **Resolution.** A final message stamped `+29m` reads "metrics back to baseline. resolving."

The thread therefore preserves a discarded first guess alongside the eventual explanation. The canary did pass, but its sample was too small to reveal the errors.

The repository that holds this fixture is the On-Call Kit, which puts Claude in a team's incident channel. Anthropic marks it as a reference implementation that is not maintained and does not accept contributions.